Rules, folder paths and a user name are examples of the session details that can appear in requests from Claude Desktop on third-party (3P) to an LLM gateway. They travel in `safeguards`, together with an `anthropic-beta` value, so the provider can check risky actions. Both are attached to Auto requests and to Claude tab Manual requests while server-side Auto mode checks are on, through the key `inferenceGatewayAutoModeServerChecks` (since 4.16336.0, deprecated for Auto mode).